**Is it true I can start Learn with Coursera just by saying what I want to learn, without calling it by name?**

Yes. The Learn with Coursera plugin in the Claude plugin marketplace activates automatically when it detects a learning goal, so you express your learning intent in natural language. Its listing suggests prompts such as "Teach me SQL for product management," "I want to get better at negotiation," and "Help me prepare for a cloud certification." A longer, more conversational example from the listing is "I need a real foundation in Python — I keep using AI but don't understand what's happening." Make sure that the Coursera connector is enabled, since the plugin requires it for catalog search and content delivery.